Doppel's sealed holdout set is a collection of test cases that models are never tuned against. Anthropic's case study on Doppel reports that, with Claude, accuracy on this set rose from about 90% to 97% as of December 2026. It also reports that Doppel cut the number of legitimate emails flagged as malicious by about 68%, with no dip in malicious recall, the share of malicious emails that get caught.